**Already have a public API or CLI?**

A product that exposes a public API or a CLI may not need an MCP connector, the plugin piece that points Claude at a developer-hosted MCP server. The condition is that Claude must be able to use the API or CLI directly. If it can, the developer may leave the connector out of the Claude plugin and explain how to use the existing interface through the plugin's skills.